**`org_invite_link_generated`, `org_invite_link_disabled` and `org_invite_link_regenerated`**

These three activity types in the Claude Compliance API feed, read with GET `/v1/compliance/activities`, cover changes to an organization's invite link. `org_invite_link_generated` records that an invite link was generated. `org_invite_link_disabled` records that the link was disabled. `org_invite_link_regenerated` records that the link was regenerated, which invalidates the previous link. Each of them carries an `actor` plus the optional fields `id`, `created_at`, `organization_id` and `organization_uuid`.